A Java service at an esports tournament organizer maps every permission detail on its agent's tool calls to a fixed enum and throws an exception on anything else. The team likes the strictness, but one unexpected string would take down the match-day console.

Clients of Claude Managed Agents (beta) should tolerate values they do not recognize in two places on a tool-use event. The first is the `type` inside the `evaluation` object, which names the policy behind the outcome, such as `always_allow`, `always_ask` or `auto`. The second is `reason_code`, which appears under `auto` with values such as `high_risk` and `indeterminate`. It is called `reasonCode` in Java and PHP and `ReasonCode` in C# and Go. Replace the exception with a fallback branch that keeps processing the event. The outcome itself, `"allow"`, `"ask"` or `"deny"`, is still in the top-level `evaluatedPermission` field.